**Porting our TypeScript client to Go: do I rebuild the token cache?**

*The old code wraps `bearerTokenProvider` in a cache, and another path passes `googleAuth`. What are the Go equivalents for Claude Models on Google Cloud (Anthropic managed)?*

Drop the cache. The Go client's `TokenSource` option takes an `oauth2.TokenSource`, and the client holds on to the token until it expires. That differs from the other SDKs, where caching and refreshing fall to you.

The `googleAuth` path has no counterpart, because the Go SDK offers no option for passing a Google credentials object. In Go, the credential choices are a `TokenSource` supplied at client creation or, when none is supplied, Application Default Credentials (ADC), Google's standard credential lookup.